**Questions and answers: Claude Code fast mode on restricted networks**

Fast mode is Claude Code's lower-latency, higher-cost configuration. On the Anthropic API, Claude Code first runs an availability check, a request to `api.anthropic.com` that establishes whether the organization has fast mode.

**All our outbound traffic goes through an HTTP proxy. Will the check fail?**
Not because of the network block, as long as the proxy can reach `api.anthropic.com`. The check uses a configured HTTP proxy, so a block causes failure only where that host is unreachable through the proxy too. What the check does not follow is `ANTHROPIC_BASE_URL`.

**What does "Fast mode unavailable due to network connectivity issues" tell me?**
It tells you that the availability check did not succeed, for instance because `api.anthropic.com` is blocked. Requests continue at standard speed.

**My colleague on the same network still has fast mode. How?**
An earlier successful check keeps working from its cached result. For that reason a blocked check mostly hits new installations.

**How do I get fast mode back after that message?**
Allowlist direct egress to `api.anthropic.com`, or set `CLAUDE_CODE_SKIP_FAST_MODE_NETWORK_ERRORS=1`. With the variable set, a failed check is treated as available.

**Can that variable override an administrator?**
No. A "disabled by your organization" response is still honored.

**We would rather have no fast mode at all. Which variable does that?**
Set `CLAUDE_CODE_DISABLE_FAST_MODE=1`, which disables fast mode in Claude Code entirely.